**Our backfill would need about 1,500 Compliance API calls a minute. What happens past 600, and who can raise it?**

Once the parent organization (or a standalone Claude Console organization) has used its shared 600 requests in a 1-minute window, further requests to `/v1/compliance/*` get HTTP 429 Too Many Requests with this body:

```json
{
  "error": {
    "type": "rate_limit_error",
    "message": "Compliance API rate limit of 600 requests per minute per parent organization has been exceeded. Retry after the time indicated by the retry-after header. Quote the request-id response header when contacting Anthropic support."
  }
}
```

Match on the status code and on `error.type` being `rate_limit_error`, since message text might be reworded over time. To get a higher limit, contact your Anthropic representative. Until then, pace the backfill to fit within 600 per minute, counting the traffic from other keys that share the budget.